Storage buckets are where a weather forecasting startup's tooling already looks for work, and its engineer asks whether Anthropic's flagged cases can arrive there as well.

They can. Alongside the Safety Cases API, which is in beta and part of the Compliance API, Anthropic can write Safety Cases to a bucket in the customer's own cloud account. These Safety Case files are a second way to read Safety Cases and respond to them. They reuse the API's field names, but the set of fields differs:

- Safety Case files lack `type` and `organization_id`, and they add `schema_version`, `transcripts[].object_key` and `derived_data_object_keys`.
- Safety Notice files, which hold Anthropic's messages, also lack `type` and `organization_id`, and they add `schema_version`.

A loader for the files can't rely on `type` to tell what it has opened. Some shared fields hold different values too, such as times in whole seconds.